Why ads may not be converting, where the conversion funnel drops off, and where conversions get credited across channels are questions of attribution and funnel diagnosis. Within Adspirer Marketing Analytics, the read-only Claude marketplace plugin from Adspirer, these questions are handled by one dedicated skill, which is named `adspirer-analytics-attribution`.